**Keeping one domain out of web fetches everywhere**

A support manager notices that Claude sometimes retrieves pages from an outdated product site whose instructions are wrong. Agents use chats, analysts run tasks, and engineers work in Code sessions, all in Claude Desktop. So far, everyone has been adding "don't use the old site" to their prompts.

A managed setting fits better than repeated reminders. `disabledBuiltinTools` lists the built-in tools that an administrator disables, and it accepts entries of the form `WebFetch(domain:…)`, which name a domain for web fetch. Claude Desktop v20.24353.0 (2027-01-05) made those entries apply to web fetch in chats, tasks, and Code sessions.

The administrator adds an entry such as `WebFetch(domain:old.example.com)` to `disabledBuiltinTools`. On devices running that release, the single entry covers web fetch for all three groups of users.